**Q: A skill I uploaded a while ago in Claude Desktop for Claude for Government has its instructions, but the scripts and reference files I packed with it are missing. What happened?**

Your upload likely predates Claude Desktop 2.19675.1. A skill uploaded before that version kept its instructions file, `SKILL.md`, and none of its other files.

To get the missing files back:

1. Update the Claude Desktop app.
2. Upload the original skill file again.
3. Select **Upload and replace**.

Think about your edits before the last step. **Upload and replace** overwrites any changes that you made to the skill, so the result reflects the original file and not your later revisions.